If an app connects to Zoom RTMS twice with the same stream ID, the later connection kicks out the earlier one, because RTMS allows just one connection per stream. The Zoom Plugin for Claude lists this among its critical gotchas and marks the following as wrong:

```javascript
connectToRTMS(serverUrl, streamId);  // Connection 1
connectToRTMS(serverUrl, streamId);  // Connection 2 - kicks out Connection 1!
```

Its fix is to track open sockets in a map and connect only when `!activeConnections.has(streamId)` is true.